`CMA_explore_unfamiliar_codebase.py`, a Claude Managed Agents notebook in Anthropic's claude-cookbooks repository, has no checked-in repository fixture. Its sample repository is small enough to be generated in memory by a helper:

```python
utilities.make_unfamiliar_repo_zip()
```

Anthropic's reasoning is that the helper is shorter and easier to read than a directory of stub files would be, and that it keeps the planted trap in one obvious place. The trap is a stale `ARCHITECTURE.md` describing an old monolithic layout that no longer matches the real microservices code.